**Connecting a published Guardrail to Claude Code**

After you publish a version of an Amazon Bedrock Guardrail for content filtering, Claude Code has to be connected to it. A deployment with a Claude apps gateway uses the gateway's own steps for applying a guardrail. Without a gateway, two headers do the job: `X-Amzn-Bedrock-GuardrailIdentifier` and `X-Amzn-Bedrock-GuardrailVersion`. Add them to your settings file as the value of `ANTHROPIC_CUSTOM_HEADERS`, replacing `your-guardrail-id` with your own identifier:

```json
{"env": {"ANTHROPIC_CUSTOM_HEADERS": "X-Amzn-Bedrock-GuardrailIdentifier: your-guardrail-id\nX-Amzn-Bedrock-GuardrailVersion: 1"}}
```